Claude Desktop on 3P can receive managed settings from a bootstrap server, and the keys governing that arrangement are grouped under Source, with none marked as working with the Admin Console. Using bootstrap config is `bootstrapEnabled`, and the config URL is `bootstrapUrl`. OIDC parameters go in `bootstrapOidc`, request headers in `bootstrapHeaders`, and a helper script for those headers in `bootstrapHeadersHelper`. Trusting bootstrap-delivered settings is handled by `trustBootstrapDelivery`.